**Q: If I get an input wrong when connecting through a Server Card in the MCP Inspector CLI, what does the failure look like? And will my token show up in the error text?**

With `--server-card <url>`, which connects to the server a card describes, a required input that you didn't give fails the run with exit `1`. The error names every missing input and the flag that supplies it, `--header` or `--card-var`. A value outside the card's `choices` fails the same way, as does a `--card-var` the remote doesn't declare.

A value the card declares secret is masked as `********` in these errors and in the error envelope of any later failure, even when the value sits in the URL path. The masking applies to values that the card declares secret.